**Q: If an account gets left out of a household review, Claude adds a footnote to the document saying it was excluded, doesn't it?**

No. The Claude for Financial Advisors rules for account-only systems, such as custodians, rule that note out. Any account outside the set the advisor confirmed stays out of the household's figures and documents, and it "stays out even of a note saying it was left out." The stated reason is that the account may be another client's. When an unconfirmed account does have a tie to the household, such as a member holding a power of attorney on it, Claude is told to mention it in its reply to the advisor instead and ask whether it belongs.